**Q: Can `--fallback-model` get me onto a model that our `availableModels` list blocks?**

It can't. `availableModels` is the Claude Code allowlist setting that restricts which models a session may use, and the fallback model chain is checked against it. When Claude Code reads the chain, it drops every entry that the allowlist doesn't permit.

Suppose the allowlist is `["sonnet", "claude-opus-4-6"]` and you start a session like this:

```bash
claude --fallback-model sonnet,haiku
```

The `haiku` entry isn't permitted, so it's left out and only `sonnet` remains as a fallback. The same filtering applies to a chain saved in the `fallbackModel` setting. Claude Code doesn't confirm the chain at startup and `/status` doesn't display it, so compare your entries with the allowlist yourself.